**Declare first, switch on by name later**

To hand Claude a forecast tool only once a resource becomes available, do two things in Python. Declare the tool in `tools[]` up front, marked hidden, then append a system message to `messages[]` that names it.

```python
# in tools[]
{"name": "get_forecast", "description": "Get 5-day forecast",
 "input_schema": {"type": "object", "properties": {"city": {"type": "string"}}},
 "defer_loading": True}

# appended to messages[]
{"role": "system", "content": [
    {"type": "tool_addition", "tool": {"type": "tool_reference", "name": "get_forecast"}},
]}
```

The prior declaration is mandatory for this pattern, a `tool_addition` by reference in the Claude API's mid-conversation tool changes beta (beta header required, unavailable on Claude Sonnet 5).